`RecordingControls`, the React example for the Zoom Video SDK for Web in the partner-built Zoom plugin (anthropics/knowledge-work-plugins), subscribes to two SDK events inside `useEffect`. On `recording-change` it copies `payload.state` into its status; on `individual-recording-change` it opens the consent dialog when `payload.state === 'Ask'`. A cleanup function detaches both handlers with `client.off(...)`, and the effect's dependency array is `[client, recordingClient]`.

```typescript
const handleRecordingChange = (payload: { state: RecordingStatus }) => {
  setStatus(payload.state);
};

const handleIndividualRecording = (payload: { state: string }) => {
  if (payload.state === 'Ask') {
    setShowConsent(true);
  }
};

client.on('recording-change', handleRecordingChange);
client.on('individual-recording-change', handleIndividualRecording);
```